**Design note: planning a CMEK workspace around a Google Cloud KMS key**

*Goal.* Protect a Claude Platform workspace with a customer-managed encryption key (CMEK) held in Google Cloud KMS, configured through the Admin API with the Python SDK. This plan covers Claude Platform only; Claude Models on Google Cloud (Anthropic managed) has separate CMEK steps.

*Workspace choice.* The key goes on a workspace that retains data. We will use a new workspace. Attaching a key to an older one would leave its existing data under Anthropic's key.

*Registration.* The key is registered as an external key, with `type` set to `"gcp"` and the full resource name of the key in `key_name`.

```python
import anthropic

client = anthropic.Anthropic()

external_key = client.organization.external_keys.create(
    display_name="<friendly-name>",
    geo="us",
    provider_config={
        "type": "gcp",
        "key_name": "projects/<project-id>/locations/<region>/keyRings/<keyring-name>/cryptoKeys/<key-name>",
    },
)
print(f"id: {external_key.id}")
print(f"display_name: {external_key.display_name}")
```

*Values to record.* The response has `type` equal to `external_key`, the `display_name` that we chose, and an `id` with the prefix `ekey_`. We store that ID, because validation needs it and so does attachment.

*Irreversible step.* Creation and validation come first, and attachment to the workspace comes last. Once the key is attached, the action can't be reversed, so a second person confirms the workspace and the external key ID beforehand.

*Key lifecycle.* Deleting the key in Google Cloud KMS would make the protected data unrecoverable, and Anthropic can't restore it. The owners of the key ring need to know which key backs this workspace before they remove anything.